When Anthropic expanded the credentials open to Claude Partner Network members, it added three role-based certifications alongside the one already in place. The existing credential was Claude Certified Architect: Foundations. The additions were a second Architect certification, Claude Certified Architect: Professional, and two Foundations certifications for other roles, named Claude Certified Associate: Foundations and Claude Certified Developer: Foundations.